**A trained schema with execution in your application**

Some Claude API tools spare you from writing a schema but still need your code to carry out the work. Claude requests an operation in a `tool_use` block, your application performs it, and you send back a `tool_result` block with the outcome. The schema comes from Anthropic, which has trained Claude on it. Five tools work this way: browser use, computer use, text editor, bash, and memory. Together they are called Anthropic-schema client tools.